# Change-control policy (template) for a live Sign in with Claude app

**Scope.** This policy covers edits in the Claude Console to a published OAuth app that uses Sign in with Claude (beta) under the standard review process. Changes need no review for organizations that Anthropic invoices, and members of an organization-only app can sign in during a change's review.

**Why a policy is needed.** The edits below save at once and return the app to Anthropic's review.

**Tier 1: sign-in usually continues.**

- A new name or logo
- A new homepage on the same hostname
- A new redirect URI, unless the domain rules exempt it (adding a URI on `localhost`, for example, starts no review)

While the review runs, people see the homepage's hostname where the app's name and logo normally appear. Tell the support team before saving.

**Tier 2: sign-in drops to test users.** Adding, removing or changing the homepage's hostname shuts out everyone who isn't a test user until Anthropic approves it. Moving from `example.com` to `www.example.com` is such a change, and so is any other subdomain. There is no rollback, because changing the hostname back leaves the limit in place. Require the product owner's sign-off.

**Never allowed.** Don't use a hostname that contains or imitates `claude` or `anthropic`. It limits the live app to test users.

**Tracking.** Log the date of every edit that starts a review. A Tier 1 edit can still end with only test users able to sign in, in two ways: Anthropic declines it, or it remains unapproved after 14 days. A follow-up edit buys no extra time, because the 14 days don't restart.